At a coffee roastery, the agent that tracks green-bean inventory turned out to hold a token for the payroll tools. Nobody had forged anything: the login server saw a known agent and gave it what it asked for.

Recognizing the agent is only part of accepting a workload authorization grant, the JWT that a self-hosted Claude Managed Agents deployment trades for an access token. The deployment's users choose the MCP server and the scope, so the OAuth authorization server has two permission checks to make on each request.

First, the agent must be allowed to use the MCP server named in the `resource` parameter. The inventory agent asking for the payroll server fails here. Second, the agent must be allowed what the `scope` parameter requests. When `scope` is absent, the server's default applies, and the agent has to be allowed that default too.